Pricing the tail means comparing Claude models on the hardest tenth of your tasks, not on the median task. The tasks that the cheaper model fails decide the bill on Claude Platform. A failed task still bills its tokens. The retry is billed next, and whatever the failure costs downstream comes on top of that.